`/singlestore-explore` is a slash command in the SingleStore plugin for Claude Code. It summarizes a database schema, and the summary includes shard keys, sort keys and indexes. Schema exploration is one of the features named in the description of the plugin, which SingleStore made and which is listed in the Claude plugin marketplace.

```
/singlestore-explore
```